For each request to Claude, a builder limiting output has to pick one of two approaches: lookup values such as product IDs, or sentences checked against the builder's own content. Both are output guardrails for non-promptable offerings, which need limits enforced by the product. The choice is forced because the features behind them, structured outputs and citations, can't be combined in a single request.